**`WaitForMcpServers` and automatic reconnection in Claude Code**

`WaitForMcpServers` is a tool that Claude Code can add to a request sent while a remote MCP server reconnects automatically after a dropped connection. In a session without tool search, the reconnection itself keeps the prompt cache and leaves the server's tool definitions unchanged. If the conversation hasn't listed `WaitForMcpServers` yet, a request during the reconnection can add it, and that invalidates the cache one time. The tool then remains listed for the rest of the conversation.